**How to set up a morning briefing in Claude Cowork**

These steps prepare Claude Cowork to write a briefing each morning and a wrap each evening.

1. **Add the Productivity plugin if you can.** It ships with the `/start` and `/update` skills as a starting point. When an admin manages your plugins and this one isn't available yet, skip the step, because the prompt in step 5 works without the plugin.

2. **Connect your tools.** Add a connector for each tool that you want Claude to use, so that Claude works directly with your systems. You control the permissions and the access.

3. **Set a working folder.** Create a folder named `Daily` and point Claude at it. Every morning briefing and evening wrap is written there in a file named by date, in the form `YYYY-MM-DD.md`, such as `2026-04-28.md`. The evening run can then read what the morning run set out to do, and Monday's briefing can look back over last week.

4. **Create a project from that folder.** The project keeps your priorities, your mute list and your tone attached.

5. **Run the prompt.** With `Daily` selected in Cowork's chat bar, send this:

```text
Run my morning briefing. Tell me what's on fire, what's due, who's waiting on me, and the three things I should do first. Keep it under a page. Tonight I'll ask you to run /update and you'll write the wrap: what got done, what slipped, and what tomorrow opens with.
```